**A colleague sent me a link to a zipped Claude Code plugin. Do I have to download it myself before I can use it?**

No. The `--plugin-url` flag has Claude Code fetch a plugin `.zip` archive from a URL, for the current session only:

```bash
claude --plugin-url https://example.com/plugin.zip
```

There are two ways to load more than one. Repeat the flag, or put space-separated URLs inside a single quoted value:

```bash
claude --plugin-url https://example.com/a.zip --plugin-url https://example.com/b.zip
claude --plugin-url "https://example.com/a.zip https://example.com/b.zip"
```